On Monday morning three things break at a travel-booking company: the chat assistant's requests fail, the overnight batch shows errors, and an itinerary agent can no longer reach its remote tools. All three use Model Context Protocol (MCP) servers.

The shared cause to check is the organization setting **Allow access to the MCP connector**, on the **Capabilities** page of the Claude Console. The MCP connector is a beta feature, and when an organization admin turns this setting off, each symptom follows. A Messages API request carrying `mcp_servers` fails with error code `organization_mcp_servers_disabled`. Within a message batch, each request that includes `mcp_servers` receives an `errored` result. Claude Managed Agents sessions can't use MCP servers. The setting is offered only on the Claude API, Claude Platform on AWS, and Claude Models on Google Cloud (Anthropic managed).